**Claude availability in Central America**

Claude is accessible in six Central American countries. In alphabetical order, they are Belize, Costa Rica, El Salvador, Guatemala, Honduras and Panama. Anthropic names each one on its list of supported locations, the places from which people can access Claude, published in the Claude Help Center.